Working alone on a pottery studio's class-description generator, a developer has pieced together a long list of Azure commands for connecting the studio's own encryption key to Claude, and she isn't confident about their order.

Claude Code can set the feature up for her. The feature is customer-managed encryption keys (CMEK) with Azure Key Vault, available for Claude Platform and Claude Enterprise, and this prompt starts it:

```text
/claude-api help me configure a customer-managed encryption key with Azure Key Vault
```

The prerequisites for CMEK are worth confirming beforehand: CMEK turned on for the organization, the Compliance API on, and Anthropic's approval for Access Transparency. She also needs to be an Organization Admin on Claude Platform (or an Owner or Primary Owner on Claude Enterprise), with Azure rights to create keys, assign RBAC roles, and create service principals.